# Pairing Session: "Which Tools Actually Use My `ant` Login?"

Tomás had just run `ant auth login`, which stores an OAuth profile (a saved login with a short-lived token) for Anthropic's `ant` CLI. He asked Mei how far it reaches.

**Tomás:** Do I have to pass anything to my SDK code now?

**Mei:** No. Both `ant` and SDK calls pick the profile up automatically. A bare `Anthropic()` client works.

**Tomás:** Then why does our old shell script fail? It reads `ANTHROPIC_API_KEY` and builds its own request.

**Mei:** A script that reads the variable directly never looks at a profile. It needs a static key in `ANTHROPIC_API_KEY`. Setting that variable in the environment is also how `ant` authenticates with an API key, and an exported key overrides your profile (from `ant` 2.17.0, all but one passed with `--profile`), so be careful where you export it.

**Tomás:** And Claude Code?

**Mei:** Claude Code and the Claude Agent SDK resolve profiles the same way. The exception is when `CLAUDE_CONFIG_DIR` is set and that directory has its own profile, named `claude-code-` plus eight characters.

**Tomás:** Yesterday I had to sign in again after Claude Code ran `ant` for me.

**Mei:** Was the Bash sandbox on? A sandboxed call can't save a renewed token, and that can send you back to the login. Look at the `expires` time in `ant auth status`. Once it has passed, type this in Claude Code before anything else calls `ant`:

```
! ant models list
```

The `!` runs the command outside the sandbox, where the renewed token can be saved.